**Briefing: the "Agents that remember" workshop at Code with Claude**

"Agents that remember" is a workshop on the Code with Claude event program, led by Sam Jiang of Anthropic. It runs for 45 minutes, in the 12:00 – 12:45 slot of the day's agenda.

*The problem it addresses.* The workshop's description opens with this statement: "Every time you close a session, your agent loses everything it learned." The workshop is about getting what an agent learns to carry over from one session to the next.

*What participants do.* The work has two parts, taken in order. Participants first wire persistent memory onto a Claude agent. They then use Dreaming, which the workshop presents as the means to batch-consolidate past transcripts into structured recall. The input to this second step is the transcripts of earlier sessions, processed as a batch, and the output is recall in a structured form.

*What it promises.* According to the description, participants finish the 45 minutes with two things. One is an agent that remembers across sessions. The other is knowing how to set up the same arrangement for their own agents.

*Who leads the nearby workshops.* On the same agenda, Koki Yoshida of Anthropic leads "Ship your first Managed Agent" at 11:00 – 11:45, the workshop listed directly before Sam Jiang's.